**Q: I've built a few Falcon Fusion workflows and I'm wary of generated YAML with made-up action IDs. How does the CrowdStrike Falcon Fusion plugin for Claude deal with that?**

Falcon Fusion action IDs are hex values that can only be discovered through a live API search. The plugin's Claude marketplace listing says it "never uses placeholders or guessed values" for them. Instead, Claude searches the action catalog for the right platform actions and resolves their real IDs and parameters before it authors the workflow YAML. The listing presents this as part of the discipline the plugin enforces to prevent common failures.